A grant or fellowship application needs specific aims, a risk mitigation story, a case for impact and a timeline, and a researcher who has finished the problem selection workflow already has documents for each. Ideation (Skill 1) supplies the aims, the Risk Assessment (Skill 2) the mitigation, the Impact Assessment (Skill 3) the impact case and the Decision Tree (Skill 5) the timeline, with the Integrated Plan (Skill 8) as the starting point. That mapping is the advice of Skill 9, the Meta-Framework of the scientific-problem-selection skill in Anthropic's bio-research plugin (knowledge-work-plugins repository).